**Q: Where do the links in the S&P Global funding-digest deals table go, and where does the ID in them come from?**

Each one opens the deal in Capital IQ. The funding-digest skill in the S&P Global plugin (anthropics/financial-services repository) gives every row of its Top Deals table a Deal Link cell containing the clickable text "View →". The URL follows this pattern:

```
https://www.capitaliq.spglobal.com/web/client?#offering/capitalOfferingProfile?id=<transaction_id>
```

The placeholder `<transaction_id>` is replaced with the `transaction_id` value that the tool `get_rounds_of_funding_from_identifiers` returns for the round.